**When we bill a request to a customer through Linked billing, we send the company's user profile ID, so the individual user disappears from the request. Could I pass their email address somewhere so Anthropic knows who sent it?**

There is a field for identifying the person, but an email address doesn't belong in it. On a Claude API request that the customer pays for under Linked billing (a beta feature), the profile ID names the customer's organization, and `metadata.user_id` tells Anthropic which person inside that company the request came from.

The value of `metadata.user_id` must be an opaque ID for the person. Never put a name, an email address or a phone number there. Sending it doesn't replace the profile ID: the customer's linked profile still goes on the request.